**Q: I'm new to all this. Does being in Claude Startups give a company any way to talk with people at Anthropic, or is it only credits and discounts?**

It includes time with Anthropic staff. Among the benefits Anthropic announced on October 6, 2026, Claude Startups members can get office hours with Anthropic's Applied AI team, and those office hours are virtual. They sit alongside the other benefits in that expansion: a free year of the Claude Team plan for companies new to Team, a one-time $1,000 credit for the first-party Claude API through the Claude Console, and partner offers in the Claude Startup Stack.